**Whose views do you hear in Anthropic's "Advancing Claude for Financial Services" webinar?**

Two sets of voices. Anthropic's leadership gives firsthand perspectives on the future of AI in financial services, and the featured Anthropic speakers are Nicholas Lin (Head of Product for Financial Services) and Eleanor Dorfman (Head of Industries). Executives at financial institutions and Anthropic partners share their AI adoption experiences. Four outside firms are represented:

- Moody's: Cristina Pieretti, GM & Head of Digital Content & Innovation
- RBC Capital Markets: Endri Mani, Managing Director & Head of Commercial Innovation
- The Carlyle Group: Andrew Leventhal, Principal Applied AI
- Amwins: Josh Street, Chief Information Officer

The webinar is available on demand on claude.com.